`BetaManagedAgentsCustomToolParams`, imported from `anthropic.types.beta` in the Anthropic Python SDK, is the type of a custom tool declaration for Claude Managed Agents (beta). A Model Context Protocol (MCP) tool, `mcp.types.Tool`, converts into it field by field:

```python
from typing import Any, cast
from anthropic.types.beta import BetaManagedAgentsCustomToolParams
from mcp import types


def to_custom_tool(tool: types.Tool) -> BetaManagedAgentsCustomToolParams:
    return {
        "type": "custom",
        "name": tool.name,
        "description": tool.description or tool.name,
        "input_schema": cast(Any, tool.inputSchema),
    }
```

The function leaves out `permission_policy`. Add one per tool, because custom tools default to `always_allow`.